**Optional values to expect in a grant's claims**

An agent name like "Ticket triage", a configured scope like `tickets:read` and an account label like `acme-prod` share two traits in Claude Managed Agents: the customer sets them instead of Anthropic, and each can be missing from the JWT. The name, truncated at 64 characters, is the `nickname` claim. The scope on the customer's credential, when one is configured, is `scope`. The server operator's identifier for the customer's account, when the credential has it, is `aud_tenant`. All three belong to the workload authorization grant, a beta feature offered on request.